A university events officer runs a recurring series of guest lectures on Zoom and asks the campus IT team whether code can save a reusable setup and show which ones a host already has. Webinar templates are the relevant feature, and the Zoom Meetings API handles them per user. The endpoint inventory in the partner-built Zoom plugin, part of Anthropic's knowledge-work-plugins repository, lists two operations that share one path:

```
GET  /users/{userId}/webinar_templates
POST /users/{userId}/webinar_templates
```

The GET call, whose operation ID is `listWebinarTemplates`, lists the templates. The POST call, `webinarTemplateCreate`, creates one. Because the path contains `{userId}` and no webinar ID, the IT team addresses both requests to the host's user. Both sit under the base URL `https://api.zoom.us/v2`, and the exact scopes should be checked on the Zoom API Hub operation page first.